**Is the Tunnels API stable, and does it need a special header?**

*We're planning an integration on the Claude API's tunnel endpoints. I assumed they were generally available and that we'd get the usual warning before anything changes. Right?*

No on both counts. The Claude API's Tunnels API is in research preview, and it may change without a deprecation period, so plan for changes arriving with no transition time. It also requires a beta header on your requests, including calls such as `POST /v1/tunnels/{tunnel_id}/reveal_token`, which reveals a tunnel's connector token:

```
anthropic-beta: mcp-tunnels-2026-06-22
```

Copy the value exactly, date included.